"Where do I create a record for each of our shoppers?" asks a developer on a plant-care subscription app. He has just learned that Claude Platform can manage an organization from code, and he is searching those endpoints for a way to describe the people who chat with the app's assistant.

He is looking in the wrong API. The Admin API, under `https://api.anthropic.com/v1/organizations/*`, manages the Anthropic organization: its members and roles, invites, workspaces, API keys and similar resources. His shoppers are end customers, and profiles for end customers belong to a separate API called User Profiles.

The split for his app is therefore simple. Inviting a colleague or changing a teammate's role goes through the Admin API. Anything about a profile for a shopper goes through User Profiles.